With the prompt for her workout-plan generator finally tuned, a developer queues up every cheaper Claude model and effort combination to see which ones now pass. The batch would consume most of her remaining eval budget.

The cost-reduction search calls for a much smaller test here, the "down-left" re-probe. It covers exactly one cell, meaning one model × effort combination: either one effort notch lower, or one model tier lower at the effort that just passed. The search is not reopened. If that cell passes at a cost under the incumbent's, where the incumbent is the configuration currently chosen, it becomes the configuration that the final joint confirm tests. If it does not, the incumbent stands. She should re-check prompt-cache health after the change, since the cache is per-model and a top-level effort change can invalidate it.